`between_tools`, which turns thinking off on Claude Sonnet 5.5, brings three restrictions in the Claude API, each enforced with a 400. Effort `xhigh` or `max` returns `output_config.effort 'xhigh' is not supported when thinking is disabled on this model. Use effort 'high' or below, or enable thinking.` Placing `display`, `budget_tokens` or `block_binding` beside it fails. A per-message effort change fails too, with a message such as `messages.N: output_config.effort 'low' differs from the 'high' in effect before it; ...`.